**Am I right that the sox-testing skill only takes a fixed list of control areas, so I can't point it at one particular control?**

That's mistaken: the control-area argument also accepts any specific control ID or name. In Anthropic's Finance & Accounting plugin (anthropics/knowledge-work-plugins), the sox-testing skill lists these named areas:

- `revenue-recognition`: revenue cycle, order-to-cash
- `procure-to-pay` or `p2p`: procurement and AP
- `payroll`: payroll processing and compensation
- `financial-close`: period-end close and reporting
- `treasury`: cash management and treasury
- `fixed-assets`: capital asset lifecycle
- `inventory`: inventory valuation and management
- `itgc`: IT general controls (access, change management, operations)
- `entity-level`: entity-level and monitoring controls
- `journal-entries`: journal entry processing

Any of these, or a single control's ID or name, goes in the first position of `/sox <control-area> <period>`.